**What a validating SDK helper compares the response with**

A validating helper, meaning a Claude SDK structured outputs helper that validates responses, checks each response against the schema as you originally wrote it, with all of its constraints. The check runs in your code. A constraint such as `minimum: 100` is included, even though schema transformation removed it from the simplified schema sent to Claude. The step is conditional: it takes place only if the helper in use validates responses.